The earnings-annotated stock price chart in S&P Global's earnings-preview-beta report template is a line chart of 1 year of daily closing prices. A vertical dashed line, drawn by the Chart.js annotation plugin, marks each earnings date. Every line carries a label with the quarter name and the 1-day post-earnings stock move, colored green for a positive reaction and red for a negative one. The 1-day move compares the closing price on the earnings date with the close of the next trading day. Earnings dates are passed to `createAnnotatedPriceChart` in this shape:

```js
{ date: '2025-05-15', label: 'Q1 FY26', move: '+3.2%' }
```